Marta runs IT for a logistics firm whose leadership has decided that the computing behind Claude's answers should happen on American servers. She has been searching the admin options for a way to pin that down.

Claude Enterprise has an organization setting for this, called US-only inference, offered on usage-based Enterprise plans. Inference is the model processing that takes place when Claude generates a response. With the setting turned on, every piece of the organization's inference runs on servers located in the United States.

Marta should be clear about the scope before she reports back. US-only inference governs where Claude's models process requests and nothing more. It does not decide where the firm's data is stored, and it does not change where connected third-party services handle data.